**Carrying knowledge past the end of a conversation**

Agents that run across multiple sessions lose learned patterns between conversations, and similar tasks then need the same context explained again. A new conversation begins with a new `messages` list that holds none of the earlier exchange. Notes saved as files survive that reset, so Claude can reopen them and reuse what it worked out before. On Claude 4 models such as Claude Sonnet 4.6, this capability is the memory tool, identified as `memory_20250818`. It keeps its files under `/memories` and runs as a client-side implementation.